A tool can finish its work before the Claude API response that requested it has reported why it stopped. For instance, a complete call to a database-write tool might execute while the turn is still underway, ahead of any `stop_reason` value. Developers who want every call gated on `stop_reason: "tool_use"` should know which Claude SDK setting permits this early execution of complete calls: it is `run_tools_eagerly` / `runToolsEagerly`.